Hana, a technical program manager, has connected Linear and Slack in Claude Cowork and set her retro folder. Now she faces an empty chat bar and isn't sure how to ask for meeting notes and a pager briefing in one go.

Claude Academy offers a sample prompt for this job:

```
Read the just-closed Linear cycle and two weeks of #team-platform and #oncall-platform. Write the sprint retro (shipped, slipped with reasons, themes worth discussing) and a separate on-call handoff (open alerts, toil, what the next rotation should watch). Pull quotes where they help. Keep each section to what's discussable in a 30-minute meeting.
```

The prompt names two complementary sources, asks for the reasons behind slipped work, keeps the retro and handoff separate, and sets a length limit. Hana swaps in her own channel names and runs it. It works with or without the Engineering plugin.